The type scale in the artifact style guide of Anthropic's Small Business plugin has seven steps, defined as CSS custom properties, and pages built by the plugin's skills are told to stay on it. Sizes run from `--text-xs` at 0.75rem to `--text-3xl` at 2.25rem. The largest step is reserved for the one big number on a dashboard and is meant to be used sparingly.

```css
--text-xs: 0.75rem;   --text-sm: 0.875rem;  --text-base: 1rem;
--text-lg: 1.125rem;  --text-xl: 1.375rem;  --text-2xl: 1.75rem;
--text-3xl: 2.25rem;  /* the one big number on a dashboard, sparingly */
```